`safety_review` and `incident_response` are the two reason codes in Claude Platform's Access Transparency that describe content being viewed. Access Transparency reports human access by Anthropic personnel on the Compliance API Activity Feed, with the purpose in the `reason_code` field. A value of `safety_review` means the view was part of a usage-policy or safety investigation. A value of `incident_response` means the view took place during the investigation of an incident affecting your organization.